A company selling a market-research assistant has long used Claude under an older arrangement known as legacy zero data retention, or Legacy ZDR. Its engineers want to move their multistep research agent to Claude Fable 5.2 (`claude-fable-5-2`) and assume that editing the model ID is the whole job.

Data retention needs checking first. Claude Fable 5.2 comes with a model-specific requirement of 30-day data retention. The model isn't available under Legacy ZDR, with one exception: Anthropic can expressly authorize it.

That leaves the team two routes to Claude Fable 5.2. They can use the model with the 30 days of retention that it requires, or they can obtain express authorization from Anthropic to use it under Legacy ZDR. Having the older arrangement in place doesn't by itself give access, so the engineers should settle this question before scheduling the research agent's migration.